Rafael's employer hosts its code on a GitHub Enterprise Server instance. He has opened a pull request there and assumes he can hand its number to Claude Code for a deep cloud review, as a friend does with a public project.

That route isn't open to him. Ultrareview, the Claude Code research preview, has a PR mode in which a number is passed, as in `/code-review ultra 1234`, but PR mode needs a repository on `github.com`.

For a repository on GitHub Enterprise Server, the way to go is a review of the local branch. With the pull request's branch as his current branch, Rafael leaves the number off:

```text
/code-review ultra
```

Claude Code then bundles the repository state, uploads it to a cloud sandbox, and reviews the diff between his current branch and the default branch.